**Foreground subagents and their background commands in Claude Code**

A foreground subagent in Claude Code can start a background command, which is a Bash command that runs asynchronously. That command's lifetime is tied to the subagent's run. When the run ends, the background command ends with it. How the run came to an end makes no difference: the command stops if the subagent finished, if it failed, and if it was interrupted.